A board-game rules assistant is about to reach Claude through a different platform than before. Its maintainer has a monthly job that collects consumption and spending numbers from two older reporting endpoints, and he needs to know whether that job can run in the new environment.

The endpoints are `usage_report` and `cost_report`, known on Claude Platform as the legacy Usage & Cost Reports. One page documents both of them and lists which platforms offer them, so availability is something he can check before moving. Docs URLs ending in `.md` return Markdown, which lets him read the page from a terminal:

```bash
curl https://platform.claude.com/docs/en/manage-claude/usage-cost-api.md
```

While reading, he should keep in mind that these legacy endpoints are curl-only and are not in the Claude Platform SDKs.